Late on a release day, a junior developer named Aiko sees her repository's automated Claude Code job fail with "Workflow validation failed". She has rerun it three times with the same result and does not know what to inspect or whom to tell.

For this error with Claude Code in GitHub Actions, which typically comes up with reusable workflows, the troubleshooting path has three parts:

1. Check that the workflow syntax is correct.
2. Check that all required parameters are passed.
3. If the error persists, file an issue at github.com/anthropics/claude-code-action and include the workflow configuration.

Aiko should stop rerunning the job and open the workflow file, reading it for syntax mistakes and for any required parameter left out. If both checks come up clean and the job still fails, her issue needs the workflow configuration attached.